**Unlocking the payment step only when the cart is ready**

A florist's ordering assistant should not be able to charge a card until the customer has confirmed the bouquet, and the "edit order" tool should disappear after payment. The developer rebuilds the tools array at each stage and then sees that the conversation's cached prefix is no longer valid.

Mid-conversation tool changes on Claude Platform solve this. The feature lets you offer or withdraw tools partway through a conversation without changing the tools array, so the cached prefix stays valid. It belongs to the family of mid-conversation system messages, which add instructions partway through a conversation. The florist's app keeps its tools array the same from the first request to the last, offers the payment tool once the bouquet is confirmed, and withdraws the editing tool after the charge goes through.